**When I estimate Claude Haiku 5.5 spend, can I leave cached tokens out of the prompt size? And what is `usage.speed` for?**

Keep them in. On Claude Haiku 5.5, the rates depend on prompt length under long context pricing, so choose the rates separately for each request, and count cache reads and cache writes toward that request's prompt length.

`usage.speed` matters for a different adjustment. When its value is `"fast"`, price that request at the fast mode rates. Fast mode is turned on with `speed: "fast"` on Claude Fable 5.2 or Claude Opus 5.5, and it charges twice the standard token prices for up to 2.5x higher output tokens per second.